**When Claude can't read a project's folder after an import**

A user chats inside a project brought over from claude.ai and finds that Claude has no access to the project's folder. In Claude Desktop running in third-party (3P) mode, this is expected in Chat for any folder that the import itself placed on the project. The fix is to add that same folder to the project once more, starting from **Add** next to **Folder** on the project's page, and then begin a new conversation there. The restriction is part of how the claude.ai import works.